**Q: There's an `agent.yaml` in my repo with the full request. Which shell redirections can I trust to feed it to `ant`?**

Three forms work, because each has the body ready at the moment the `ant` CLI starts: `< file`, a heredoc, and a here-string (`<<<"$body"`, available in bash and zsh). The body is a complete Claude API request in JSON or YAML. For your file, redirect it into the beta agents command:

```sh
ant beta:agents create < agent.yaml
```

If the text is already in a variable, use `ant beta:agents create <<<"$body"`, unless a required field holds a secret, since a here-string can put the body in a temp file. Readiness matters because `ant` checks stdin once and waits at most 10 ms; output from a command that is still running can arrive too late.